The ACME storefront in the anthropics/commerce-agents retail example keeps its memory in a file, `data/.memory-store.json`. That store is set up in `api/main.py`, alongside the enrichment of product details and the route behind the add-to-cart button. For the merchant portal's overview, the KPI trends and insight cards come from a separate module, `api/merchant.py`.